Lars, a QA engineer, tests one Model Context Protocol (MCP) client against three different login providers. After the same authorization code grant, one provider returns a refresh token, one does not, and the third depends on which client is registered. He is about to file it as a bug in the client.

SEP-2207, an MCP proposal created on 2026-02-04, observes that Authorization Servers can be inconsistent here. When processing an authorization code grant, different servers may behave differently in issuing refresh tokens to different clients, especially when the client does not specify `refresh_token` as a grant type or does not request the `offline_access` scope. Before filing, Lars should check those two signals in each test run. Even with both present, no token is guaranteed. The current MCP specification holds the authoritative requirements.